An online travel agency has two Claude workloads: a chat feature that makes direct Messages API calls and an itinerary planner built on Managed Agents. Both must work in Japanese, Arabic and Portuguese, and the team wants to know which platforms cover the pair before it commits to one.

Three platforms list multilingual support through both the Messages API and Managed Agents: the Claude API, Claude Platform on AWS, and Claude Models on Google Cloud (Anthropic managed). On each of them the status is available, it covers all models, and it is always on in both APIs.

The qualifier in the Google Cloud name matters. Claude Models on Google Cloud (Google managed) is a separate entry, and multilingual support is listed there only for the Messages API. To serve all three languages from both workloads, the agency chooses among the three platforms above and states the target language in its prompts.